**Why do my colleague and I see different thinking support on Microsoft Foundry?**

*She says Claude Opus 4.5 takes a thinking budget on Foundry. I was told that only Haiku does. We can't both be right, can we?*

You can, because the answer turns on who hosts the deployment. Extended thinking, the Messages API setting that pairs `thinking.type: "enabled"` with `budget_tokens`, differs across the two Microsoft Foundry hostings.

Foundry hosted on Azure supports it on Claude Haiku 4.5 and no other model. Foundry hosted on Anthropic has it available on Claude Haiku 4.5 and Claude Opus 4.5, and deprecated on Claude Opus 4.6 and Claude Sonnet 4.6. Her claim matches the Anthropic hosting, and yours matches the Azure hosting.